**How to add a second MCP server to a tunnel with restricted egress**

Suppose your cluster runs an MCP tunnel (Claude Platform, research preview) from Anthropic's Helm chart. It exposes a `docs` server, and you want to add `search`.

1. **Add the route.** Each key under `gateway.config.routes` becomes part of a hostname on your tunnel domain.

   ```yaml
   gateway:
     config:
       routes:
         docs: http://docs-mcp.internal:8080
         search: http://search-mcp.internal:8080
   ```

2. **Cover the new server in the egress policy.** Out of the box the chart denies only ingress to the proxy pod (`networkPolicy.ingress.enabled: true`). If you enabled `networkPolicy.egress.enabled: true` as well, make sure `networkPolicy.egress.mcpServers` holds a pod label selector or CIDR range that covers `search`. The cloudflared-to-tunnel-edge path is a separate setting, `networkPolicy.egress.cloudflaredEgressCIDRs`.

3. **Apply the change.** Routes and NetworkPolicy, like replica count, are routine changes that take a plain upgrade:

   ```bash
   helm upgrade mcp-tunnel \
     oci://us-docker.pkg.dev/anthropic-public-registry/charts/mcp-tunnel \
     --version 2.1.0 \
     -n mcp-tunnel \
     -f values.yaml
   ```

   Never drop `--version`; without it you may get a newer chart than you meant to run. Pass the whole `values.yaml` too, and skip `--reuse-values`. Helm deep-merges values, so a route you delete can stay in place with no error.

4. **Test from Anthropic's side.** Put `https://<route>.<your-tunnel-domain>/<path>` into a Messages API request or a Managed Agent session. Here `<route>` is `search`, and `<path>` is the path the upstream server itself serves. For comparison, the sample `hello-mcp` server, routed as `echo`, is reached at `https://echo.<your-tunnel-domain>/mcp`.